**Design note: where MCP auth client decisions get their input**

*Context.* We maintain an auth client for the Model Context Protocol (MCP) and need to know which open questions to raise with the MCP Authorization Interest Group (Auth IG).

*HTTP is the specified case.* MCP's authorization is at present defined at the HTTP transport level. The current spec draws on OAuth 2.1, Protected Resource Metadata (RFC 9728), Dynamic Client Registration (RFC 7591), and Client ID Metadata Documents. The Auth IG collects reports on how implementers made this work against real authorization servers, including the places where it proved inadequate. Our integration notes qualify as such a report.

*Other transports need patterns.* For stdio, WebSocket, and transports yet to come, the HTTP authorization spec does not apply directly. How credentials should be handled there is an Auth IG topic. We should also watch the Transports WG, the working group for transports, because its changes affect where credentials are carried.

*Registration needs operator evidence.* A client can be identified or registered through Dynamic Client Registration, Client ID Metadata Documents, software statements, or pre-registration. The Auth IG covers client identity and registration and gathers operator experience with each of these, which is the evidence we want before settling our approach.

*Why this reaches the SDKs.* Auth client implementations ship inside the MCP SDKs. For that reason the Auth IG lists SDK Maintainers as a related group, and its findings are meant to shape auth ergonomics and defaults across SDKs. Reporting our results to the Auth IG is therefore a route to influencing more than one SDK.